An agent that tests mobile apps triggers a device-farm run lasting a quarter of an hour. Partway through, the client's loop exits cleanly, logs no exception, and reports the job as finished with no test summary.

A closed stream doesn't mean a finished turn. In a Claude Managed Agents session created with async tools (`async_tools={"type": "enabled"}`, which lets the agent continue while calls run), the event stream can drop. The server can also end it with no error after several minutes without an event, and one long call like this test run is exactly such a quiet stretch.

The client should keep reconnecting until the turn is over, and after reconnecting read the session's history for the events it missed. Recording the IDs of events already handled lets it skip repeats, so the device run isn't started a second time.